A technology lead at an investment firm is writing an inventory of every action that outside software can take against the firm's portfolio system. He needs the exact list for Addepar's connection to Claude.

The Addepar MCP connector, listed on the Claude marketplace, provides 15 tools:

```
get_all_entities
get_current_user
get_exposure
get_ownership_graph
get_performance_attribution
get_portfolio_attribute_metadata
get_portfolio_data
get_private_fund_cash_movements
get_transaction_attribute_metadata
get_transactions
get_upcoming_private_fund_capital_activity
search_addepar_product_docs
search_entities
search_portfolio_query_attributes
search_transaction_query_attributes
```

Eleven of the names begin with `get_` and four begin with `search_`. He can copy these into his inventory as written. These are the tools through which the connector brings Addepar portfolio data and intelligence into Claude, where investment professionals ask questions in plain language and receive answers grounded in their firm's Addepar data.